**Q: What happens to the extra Docker Compose hosts on our Claude Enterprise MCP tunnel once a second install with the new certificate option is running? I'm not sure whether I have to touch them.**

You do. Added Docker Compose hosts still use the first install's certificate authority (CA) after the second install is set up, and you move each one yourself.

Wait until the second install passes the setup page's tool call test. Then, for each host, remove it and add it again from the second install, which becomes the new first host. Use that host's own name and directory for both actions. Moving hosts comes before removing the first install, unless the first install was removed early.